# Case narrative: Dana signs in twice to an app with offline access

A project-planning app uses Sign in with Claude, a Beta Service whose parameters and behavior can change. Its developer wants new ID tokens for a user without routing that user through Claude again, which is what a refresh provides.

**Setup.** The developer opens the app's **Permissions** tab and enables **Offline access**. The Step 1 code, which starts the authorization, gets `offline_access` appended to `scope`.

**First sign-in.** Dana clicks the button. Because of the added scope, the approval page asks her to let the app keep this access without signing in again, and she agrees. In Step 3 the back end exchanges the code, and the response now includes a `refresh_token`, which the app holds on to.

**The email lookup.** In Step 5 the database returns an account for `dana.ito+old@example.com`, while the ID token's `email` claim reads `Dana.Ito@example.com`. The app lowercases A to Z only, leaves dots and the `+old` part in place, and compares the addresses in full. They differ, so that account is left unchanged. A looser match could have put Dana in somebody else's account, and an authentication library must follow these same rules before it is allowed to link accounts. The refresh token is saved with Dana's `sub` claim.

**Second sign-in.** Weeks later Dana signs in with Claude again. The `refresh_token` from this code exchange takes the place of the one stored earlier with her `sub`.

**Ending it.** The token is part of a sign-in connection. Dana can end that connection, and so can the developer.